**Q: For uploads in the beta Messages API browser toolset, I assume I can just give `file_upload` the x/y position of the upload control?**

No, coordinates aren't accepted there. The `target` of `file_upload` must be an element reference (`BetaBrowserRefTarget`), meaning an identifier such as `"ref_7"` returned by an earlier `read_page` or `find` call. The tool sets the value of that file-input element to one or more files. Although `paths` and `document_ids` are each marked optional, at least one of the two is required. `tab_id` is optional. Here is an `input` that uses `paths`, with a made-up file location:

```json
{
  "target": { "type": "ref", "ref": "ref_7" },
  "paths": ["/tmp/photo.png"]
}
```